Monitoring credit risk with forward-looking measures and scenario analysis is one task, and judging creditworthiness while comparing risk between issuers and instruments is another. A Claude marketplace listing labels the first Risk Management and the second Credit Analysis, with the latter resting on access to comprehensive credit risk data and research. Both are stated uses of Moody's Credit MCP.